**Stopping telemetry to Anthropic from Code sessions**

Crash reports and usage telemetry that Claude Code sends to Anthropic can be switched off for Code sessions in Claude Desktop on 3P (third-party), matching the behavior in the app's Claude tab. The two configuration keys for this are `disableEssentialTelemetry` and `disableNonessentialTelemetry`. Administrators should expect a side effect from the nonessential key: plugins in local Code sessions no longer update automatically. A user can override that side effect by setting the Claude Code variable `FORCE_AUTOUPDATE_PLUGINS`.